**Q: If `CLAUDE_CONFIG_DIR` begins with a tilde, Claude Code turns that into my home directory, doesn't it?**

It doesn't. Claude Code does not expand a `~` at the start of `CLAUDE_CONFIG_DIR`, the variable that points to its config folder. The result is that each project gets its own config folder, when you probably meant to have one shared folder under your home directory.

Claude Code 2.1.352 added a warning at startup for this case: it appears when `CLAUDE_CONFIG_DIR` starts with `~`. The release added the warning only, and the `~` is still not expanded. If you see that message, give the variable a value that doesn't begin with `~`.